Shaping an entire reply and deepening the thinking behind it are different goals, and extended thinking on the Claude API gives Claude Opus 4.5 a control for each. Thinking depth comes from the fixed budget in `budget_tokens`. Influence over the response as a whole, operating alongside that budget rather than replacing it, comes on Claude Opus 4.5 from effort.